**I recalled an old `/` command in Claude Code, got a notice about a missing paste, and it wouldn't submit. A plain prompt with the same notice went through. Why the difference?**

Both prompts held a `[Pasted text #N]` placeholder whose cache file had been deleted. Claude Code doesn't send that literal string, and it names the missing paste in a notification.

In a plain prompt with other text remaining, it drops the placeholder and sends the rest. In a `/` command or a shell mode (`!`) command, removal would change what runs, so Claude Code cancels the submission. It also cancels any prompt that removal would leave empty. Your original text stays in the input, placeholder included. Delete the placeholder or edit the command, then resubmit.